**Does `httpx2` sit beside `httpx` under its own name, or can it take over the old name in my app?**

It can take over. The `anthropic` Python SDK 1.x does its HTTP through `httpx2`, the maintained, API-compatible fork of `httpx`, and the fork provides `httpx2.alias_httpx()`. Once that function has run, every `import httpx` in the process yields `httpx2`, and every `import httpcore` yields `httpcore2`. Your existing `httpx` import lines can then stay exactly as written.

Two conditions come with it. The call has to happen before any code has imported `httpx` or `httpcore`, and it is intended for applications only, so a library should not make the call for its users.